**No `data` key in the update response**

*My code reads `body["data"][0]` after POSTing new rate limits for a Claude workspace, and the key is missing. Listing works fine with the same parser. What changed?*

The update in the Rate Limits API doesn't wrap its result in a list. `POST /v1/organizations/workspaces/{workspace_id}/rate_limits/{rate_limit_id}` returns a single object for the group you changed, shaped like one item from the list endpoint's `data` array. Its top-level fields are:

- `workspace_id`
- `rate_limit_id`
- `type`, which is `workspace_rate_limit`
- `group`
- `models`
- `limits`

Point your per-item parser straight at the response body, so `body["limits"]` replaces `body["data"][0]["limits"]`. In the Python SDK, the returned value exposes `entry.limits` directly. This update route isn't offered on Claude Platform on AWS.